# Launch Checklist for an Equipment Manual Assistant

Use this list before shipping a Claude Managed Agents (beta) agent that answers technicians' questions from equipment manuals, one question at a time.

**☐ The agent produces each answer by itself.** No extra solver, checker, voter or auditor agent repeats or grades it, and the client makes no second model call or second session for that purpose. Each such pass would multiply the cost of every answer, however important accuracy is.

**☐ The materials are in place.** The agent has the manuals and tools it needs.

**☐ The `system` prompt asks for a self-check** before the reply goes out.

**☐ Effort is above the model's default,** set with `model: {"id": ..., "effort": ...}`. On Claude Fable 5.2 and Claude Mythos 5.2, stay at or below `high` unless measurements show that going further helps.

**☐ Any automated check runs without a model.** A word-for-word quote test in plain Python qualifies:

```python
def missing_quotes(quotes, manual_text):
    return [q for q in quotes if q not in manual_text]
```

**☐ Retries are capped.** When `missing_quotes` returns anything, the answer may go back to the same session, a few times at most.

**☐ Heavy reading is delegated the right way.** If one question requires many manuals or files, the agent may hand that reading to copies of itself. Its roster of delegates then has the single entry `{"type": "self"}`, its config sets `workflows: {"type": "disabled"}`, and its `system` prompt has no sentence about starting a workflow run.

**☐ The scale exception has been considered.** Dynamic workflows stay on for this agent only if a question spans hundreds of documents.